A `cache_control` breakpoint is the only point at which Claude's prompt caching writes an entry. For that reason the marked block has to stay the same from request to request. When it holds a timestamp, per-request context or the incoming message, the prefix hash differs each time and never matches. In a prompt made of a static prefix and a varying suffix, set the breakpoint on the final block of the static prefix.